"Streaming strict tool calls" belongs to a group of Claude API streaming topics that describe only models later than Claude 5.5. The group also includes "Streaming structured outputs" and the notes on strict tool inputs in "Streaming messages" and "Fine-grained tool streaming". Strict tools are those marked `strict: true`. None of these topics describes Claude Mythos Preview or models numbered 5.5 or lower, although the strict tool use warning about when to run tool calls applies to all models.